Getting just the token string out of SPIRE Agent, to test a workload's federation with the Claude API, depends on the installed SPIRE version. Running `spire-agent api fetch jwt -audience https://api.anthropic.com -socketPath /run/spire/sockets/agent.sock -output json` yields an array whose first element is the SVID response and whose second is the bundle response. The JWT-SVID sits in the first, so `jq -r '.[0].svids[0].svid'` reaches it. Without support for `-output`, drop that flag and filter the labeled text:

```bash
spire-agent api fetch jwt \
  -audience https://api.anthropic.com \
  -socketPath /run/spire/sockets/agent.sock \
 | awk '/^[[:space:]]*eyJ/{print $1; exit}'
```